Chat messages stay short while a Claude-powered app is being improved round by round against an eval: a single update per round gives the score, what ran, the next idea and a path or link. Internal bookkeeping is left out unless the user asks for it. A user who wants the fuller account of a `/claude-api hillclimb` run finds it in two files, `report.html` and `narrative.md`.